`/v1/sessions/{id}/events` is the path for the events of a Claude Managed Agents session, and Claude Platform on AWS authorizes it by method. `POST` sends events and requires the `UpdateSession` IAM action. `GET` lists events and requires `GetSession`, which also covers the stream at `GET /v1/sessions/{id}/events/stream`. Because sending and streaming map to different actions, a client that does both must be granted the pair.